**`minimumVersion` in Claude Code**

`minimumVersion` sets a floor for Claude Code updates: background auto-updates and `claude update` both decline to install any version lower than the value. Setting it to the version you're currently running lets a native installation join the `"stable"` release channel with no downgrade. The pin applies to updates only. It does not prevent Claude Code from starting, whatever version is installed.